**Connecting Claude to outside services without building every tool**

An agent often needs Claude to work with services and data that live outside the application. One route is for the developer to define each tool and run it. A developer who would prefer not to take on that work for every tool can make the connection through the Model Context Protocol (MCP). Claude Academy teaches it in a course named Introduction to Model Context Protocol.